**A 403 with "Insufficient role permissions" in a Zoom integration backend**

To block callers whose role does not fit an Express route, a backend can answer HTTP 403 with a body that names the accepted roles and the caller's role:

```javascript
      return res.status(403).json({
        error: 'forbidden',
        message: 'Insufficient role permissions',
        required_roles: allowedRoles,
        your_role: userRole || 'none'
      });
```

Here `your_role` becomes `'none'` when no role is present. The role comes from `req.user?.role`, set by the application's own auth system, and allowed roles continue through `next()`. The middleware that does this is `requireRole(allowedRoles)` from the Zoom plugin's authorization-patterns reference.